**Troubleshooting network keys in Claude Desktop on 3P**

These entries cover managed-configuration keys for proxy and IPv6 settings in Claude Desktop on 3P (third-party).

**Problem: two different names turn up for the IPv6 setting.**
An older configuration may contain `coworkVmIpv6Enabled`, while a newer one contains `workspaceVmIpv6Enabled`. They are the former and present names of one setting, shown in the app as "Enable IPv6 in the workspace VM". Before version 19.28495.0 the key was `coworkVmIpv6Enabled`. Compare the app version you are configuring with 19.28495.0 to see which name applies.

**Problem: it is unclear which key holds the proxy address.**
Two keys exist. A proxy server URL belongs in `egressProxyUrl`. A proxy auto-config (PAC) URL belongs in `egressProxyPacUrl`. Check which kind of URL the network team supplied and match it to the key.

**Problem: a plan assumes that every Connection key works with the Admin Console.**
Most Connection keys do carry the "Admin Console" badge, so the assumption is easy to make. A badge marks an additional kind of deployment that a key works with, and it is assigned key by key. `workspaceVmIpv6Enabled` has the badge. Neither `egressProxyUrl` nor `egressProxyPacUrl` has it. Plan to supply the proxy value through one of the default routes instead: an MDM (mobile device management) profile, the local configuration file, or a bootstrap server. First check the key's entry for a label that changes those routes.